Priya teaches chemistry and wants an agent to follow her method for writing lab handouts. She found an example file online with six fields at the top and stalled, because she has no license in mind and no idea what tools to list.

She can leave most of them out. In the Agent Skills format, a skill's `SKILL.md` file begins with YAML frontmatter, the block of fields at the top, and just two of those fields are required. `name` identifies the skill, and `description` says what the skill does and when to use it.

The remaining four are optional. `license` gives a license name or points to a bundled license file, `compatibility` states environment requirements, `metadata` holds extra key-value pairs, and the experimental `allowed-tools` lists pre-approved tools. Priya fills in `name` and `description`, then moves on to writing her instructions.